`AGENT_AUTH_TOKEN` is an optional environment variable of the research-agent server in Anthropic's claude-cookbooks hosting example. When it is set, requests to `/sessions/*` require the header shown below, while `/health` stays open. It should be set when there is no gateway, as in Tier 2, where Modal hands out a public tunnel. The README calls it "the minimal stand-in, not a replacement" for a gateway, because it does not scope session_ids to callers.

```
Authorization: Bearer <token>
```